# Decision Guide: Matching a Zoom Video SDK Windows Symptom to Its Fix

This guide follows the common-issues document for Zoom Video SDK on Windows that ships in the partner-built Zoom plugin in `anthropics/knowledge-work-plugins`.

**Does the build fail?**

- With an abstract class error, the delegate (the class that receives SDK callbacks) is incomplete. Implement all 80+ delegate methods.
- With "Unresolved external symbol", `sdk.lib` is not linked. In the linker settings, set Additional Library Directories to `$(SolutionDir)SDK\lib` and Additional Dependencies to `sdk.lib`.

**Does the program run without its callbacks firing?** Add a message loop.

**Does a call return an error code?**

| Code | Quick fix |
|---|---|
| 2 | Subscribe in `onUserVideoStatusChanged` |
| 8 | Add `Sleep(200)` between calls |

The abstract class, message loop, error 2 and error 8 remedies are the four quick fixes that the document lists at its end.

**Are mute and unmute not working?** The document attributes this to an attempt to control audio that is not yet connected. Hold off until `onUserAudioStatusChanged` fires, and mute or unmute only when `user->getAudioStatus().isAudioConnected` is true.

**Is more detail needed for debugging?** Turn on SDK logging through the `ZoomVideoSDKInitParams` structure:

```cpp
ZoomVideoSDKInitParams params;
params.enableLog = true;
params.logFilePrefix = L"zoom_video_sdk";
```

Setting `enableLog` to `true` switches logging on, and `logFilePrefix` supplies the prefix for the log files. The SDK writes its logs to `%APPDATA%\ZoomVideoSDK\logs\`.